**I changed our MCP tunnels management URL to `/v1/tunnels`. Is the path the only thing that moved?**

No, there are two more pieces. On June 22, 2026, the management API for MCP tunnels, a research preview feature, moved from `/v1/organizations/tunnels` on the Admin API to `/v1/tunnels` on the Claude API. The new surface used its own beta header:

```
anthropic-beta: mcp-tunnels-2026-06-22
```

It also used the WIF scope `workspace:manage_tunnels`. Update the header and the scope along with the path. The previous Admin API surface remained available during a migration window, so callers on the old path did not have to switch on the day of the move.